**Tabletop exercise: three flaws in a sandbox image**

Suppose a team runs Claude Code agents in pods, one pod for each customer, and bills each customer through Linked billing (a feature of Claude Platform OAuth, currently a Beta Service). Each pod is meant to call Claude with its customer's OAuth access token, read through a `user_oauth` configuration profile. The exercise assumes that code in one pod misbehaves and asks what it can reach.

**Flaw 1: the pod names its own customer.** The token service returns a token for whichever customer ID the pod sends. Misbehaving code can ask for another customer's token and bill that customer. The fix is to derive the customer from the sandbox's own identity, such as its pod identity, to ignore any value that the sandbox supplies for this purpose, and to deliver only the token of the customer that the pod serves.

**Flaw 2: the pod has a mounted identity token and can reach the cloud metadata server.** Code could use these to get a JWT that satisfies the app's client authentication or one of the team's federation rules. It could then act as the app or as a service account. Both forms of access should be removed.

**Flaw 3: the image carries leftover credentials.** Each one can take precedence over the profile, so requests might not use the customer's token at all. The team clears the environment variables:

```bash
unset ANTHROPIC_API_KEY
unset ANTHROPIC_AUTH_TOKEN
unset CLAUDE_CODE_OAUTH_TOKEN
```

It also removes Claude Code's `apiKeyHelper` setting and any other credential still present in the sandbox.